**Decision guide: very long outputs through the Message Batches API**

Suppose a job generates book-length manuals overnight, so it can run as a batch. Three questions settle the model.

**How many tokens is one manual?** Convert with the current tokenizer, introduced with Claude Opus 4.7, where 1M tokens is about 555k words or 2.5M Unicode characters. At that ratio 128K tokens holds roughly 71,000 words, and a 100,000-word manual needs about 180K tokens. The ratio for models before Claude Opus 4.7, about 750k words per 1M tokens, would give about 133K and understate the need.

**Must it arrive in one response?** Claude Fable 5.2, Claude Opus 5.6, Claude Sonnet 5.6 and Claude Haiku 5.5 each have a 1M-token context window and a 128K max output on the synchronous Messages API. For more, the Message Batches API accepts the beta header `output-300k-2026-03-24`, which permits up to 300k output tokens on Claude Opus 5.5, Claude Opus 5, Claude Sonnet 5.5, Claude Sonnet 5, Claude Haiku 5.5, Claude Opus 4.8, Claude Opus 4.7, Claude Opus 4.6 and Claude Sonnet 4.6. Claude Fable 5.2 is not listed, so on that model plan each manual as several requests that stay within 128K.

**What will it cost?** Batch API requests are half price.

| Model | Base input / output per million tokens | With batch discount |
| :-- | :-- | :-- |
| Claude Fable 5.2 | $8 / $40 | $4 / $20 |
| Claude Opus 5.6 | $4 / $20 | $2 / $10 |
| Claude Sonnet 5.6 | $2 / $10 | $1 / $5 |
| Claude Haiku 5.5 | From $0.10 / $0.50 | From $0.05 / $0.25 |

At the batch rate, 180K output tokens on Claude Fable 5.2 cost $3.60.